Whether rate limiting by IP address separates users of an authless MCP server depends on how the client connects. For claude.ai it does not, since web users share Anthropic's proxy addresses and only the pool as a whole can be limited. It does work for direct-connect clients, whose requests leave from the user's own machine with a distinct IP. Claude Desktop, Claude Code and other hosts fall in that group, as `abuse-protection.md` in the `build-mcp-app` skill of Anthropic's `mcp-server-dev` plugin explains.